**Q: I'm new to Dynatrace and can't write its queries yet. Does the Dynatrace MCP Server plugin have anything for going between plain language and queries?**

It does. The Dynatrace MCP Server, listed in the Claude marketplace, accesses observability data via DQL, the query language it works with, and four of its tools have DQL in their names:

- `verify_dql`
- `execute_dql`
- `generate_dql_from_natural_language`
- `explain_dql_in_natural_language`

Going by the names, the last two match your need, since one produces DQL from natural language and the other explains DQL in natural language, while `verify_dql` and `execute_dql` check and run queries. Be aware that the package is deprecated and no longer maintained. For local development its listing says to migrate to Dynatrace-for-AI + dtctl.